A support team lead wants Claude to work only in the ticketing tool and the company knowledge base, so it stays on task. So far he has typed "don't visit other sites" into every request. His organization runs Claude Desktop on third-party (3P) and is managed from the Enterprise Admin Console.

Site permissions for Claude in Chrome, Anthropic's browser extension, handle this centrally. An admin opens the **Claude in Chrome** page in **Organization settings** on claude.ai and picks one of two approaches: the extension works on every site except the blocked ones, or it works only on the allowed ones. For this team, the admin chooses allowed sites only and enters both tools with the **Add websites** button.

The choice reaches further than the extension. The built-in browser uses the same site permissions for the organization.